Before writing a thin client library for her renewable energy company's admin tools, a developer wants to know how many classes she needs to manage colleagues' Claude caps and their asks for more. The company is on Claude Enterprise, the only kind of organization that can use the Spend Limits API.

Two classes map cleanly onto it, because its eight endpoints divide into two resources of four. Spend limits read effective limits and period-to-date spend, and set or clear a per-user override:

```
GET    /v1/organizations/spend_limits/effective
GET    /v1/organizations/spend_limits/{spend_limit_id}
POST   /v1/organizations/spend_limits
DELETE /v1/organizations/spend_limits/{spend_limit_id}
```

Spend limit increase requests list members' requests for a higher limit and resolve them:

```
GET  /v1/organizations/spend_limit_increase_requests
GET  /v1/organizations/spend_limit_increase_requests/{id}
POST /v1/organizations/spend_limit_increase_requests/{id}/approve
POST /v1/organizations/spend_limit_increase_requests/{id}/deny
```

All eight take an Enterprise Admin API key, with `read:spend_limits` for `GET` and `write:spend_limits` for `POST` and `DELETE`.